**Postmortem: the overnight migration that paused at five dollars**

A team launched a long code migration as a Claude Managed Agents session and meant to allow it $500. By morning the session had done little work and sat `idle`. The create call in the Python SDK read:

```python
session = client.beta.sessions.create(
    agent=AGENT_ID,
    environment_id=ENVIRONMENT_ID,
    budget={
        "type": "limit",
        "max_list_cost": {"amount": "500", "currency": "USD"},
    },
)
```

*Cause.* The `budget` field sets a hard ceiling on the session's list cost, meaning its consumption priced at public list rates. The shape was valid: `type` is always `"limit"`, and `USD` is the only supported currency. The mistake was the unit. `amount` counts cents, so `"500"` meant $5, and the intended value was `"50000"`. Writing `"500.00"` would not have helped, because decimal forms are rejected. The field takes an integer string above zero with no leading zeros, and it is a string so that float rounding never applies.

*Impact.* No work was lost. At the cap the platform stopped issuing model requests and set `stop_reason: budget_reached`. The session was not terminated, and its history and sandbox were preserved.

*Recovery.* No event restarts a session paused this way; only changing or removing the budget does. An automated script tried `"501"`, one cent above the old cap, and received a 400: `budget.max_list_cost must be greater than the session's consumed list cost`. The session's `usage.list_cost` showed $5.03, since consumed cost usually lands a fraction past the old cap. An engineer then changed the cap to `"50000"`, and the paused work resumed automatically.

*Follow-up.* The script now derives a new cap from the reported `usage.list_cost` instead of the previous `max_list_cost`, so that the value is strictly greater than what was consumed.